**Design review: an order-status inline card for an MCP App**

The submission is an MCP App, an interactive interface displayed inside a Claude conversation, using the inline card display mode. The mockup shows nine fields in a fixed-height scrolling box, three buttons across the top, a dropdown for shipping speed, and an "Ask a question" text box.

**Nine fields in a scrolling box.** An inline card carries at most 4-5 data points. Its height should auto-fit the content, so nested scrolling is out. Trim the fields and remove the fixed height.

**Three buttons at the top.** The limit is 2 actions, and they go at the bottom of the card. Drop one button and move the other two down.

**Shipping dropdown.** Inline cards use visible controls only, with no menus or popovers. Dropdowns, context menus and popover panels can be clipped by the container's boundaries or create z-index conflicts with the host UI. A segmented button showing each speed solves this, and toggles or inline options are also preferred alternatives.

**"Ask a question" box.** Remove it. MCP Apps should avoid chat inputs and conversational UI that replicate Claude's own features.

**Order history link that swaps the view.** The card shouldn't have drill-ins, breadcrumbs or multiple views, so this link needs to go.

**Mobile check.** On mobile the card renders full-width within the conversation. Each tap target must be at least 44pt, and the content has to adapt to the narrower viewport without horizontal scrolling. Recheck both buttons against that size after the revision.